# Guardrails on what Claude Code may run: the June 2026 changes

Three Claude Code releases in mid-June 2026 adjusted the controls over commands and subagents. They touched auto mode, permission rules and the sandbox.

**Auto mode** relies on a classifier that evaluates actions. Version 2.1.178 (June 15, 2026) extended that review to subagent spawns: the classifier began evaluating a spawn before the subagent launched. This closed a gap in which a subagent could request a blocked action without review.

Version 2.1.183 (June 19, 2026) then taught auto mode to stop several destructive commands, each under its own condition:

| Commands | Blocked when |
|---|---|
| `git reset --hard`, `git checkout -- .`, `git clean -fd`, `git stash drop` | the user didn't ask to discard local work |
| `git commit --amend` | the commit wasn't made by the agent this session |
| `terraform destroy`, `pulumi destroy`, `cdk destroy` | the user didn't ask for the specific stack |

**Permission rules** gained finer matching in 2.1.178. The `Tool(param:value)` syntax matches on a tool's input parameters, and it accepts `*` as a wildcard. The rule below matches calls to the Agent tool whose `model` parameter is `opus`, and it can be used to block Opus subagents:

```
Agent(model:opus)
```

**The sandbox** moved in the permissive direction, but only by choice. Version 2.1.181 (June 17, 2026) added `sandbox.allowAppleEvents`, an opt-in setting that lets sandboxed commands send Apple Events on macOS.

The mechanisms differ in who decides. The auto mode blocks depend on what the user asked for and who made a commit, while a parameter rule and the Apple Events setting are configured by the user.